Running Claude Code sessions in parallel can mean one terminal per session, for example a feature in one and a bug fix in another. If you would rather watch all of that parallel work in one place than look across several terminals, the feature to use is background agents, which let you monitor the sessions from one screen.